**Please sanity-check my plan: one production workspace on Claude Platform on AWS, no batches, as few permissions as possible. Can that fit in a single IAM statement?**

It can, provided the principal authenticates with AWS SigV4 request signing. Five actions on the workspace's ARN are the minimal set for synchronous inference:

```json
{
  "Version": "2012-10-17",
  "Statement": [
    {
      "Effect": "Allow",
      "Action": [
        "aws-external-anthropic:CreateInference",
        "aws-external-anthropic:CountTokens",
        "aws-external-anthropic:GetModel",
        "aws-external-anthropic:ListModels",
        "aws-external-anthropic:GetWorkspace"
      ],
      "Resource": "arn:aws:aws-external-anthropic:us-west-2:123456789012:workspace/wrkspc_01AbCdEf23GhIj"
    }
  ]
}
```

Substitute your own region, account ID and `wrkspc_...` workspace ID. If the principal uses an API key, one statement is not enough: add a separate `Allow` for `aws-external-anthropic:CallWithBearerToken` with `Resource: "*"`, because that action does not bind to a workspace ARN.